**`discovery_base`, `url` and `keys` are mutually exclusive**

`discovery_base`, `url` and `keys` are the companion fields in the `jwks` object of a Workload Identity Federation issuer on Claude Platform. Each belongs to one `type`, so they can't be combined:

```json
{ "type": "discovery", "discovery_base": "https://..." }
{ "type": "explicit_url", "url": "https://..." }
{ "type": "inline", "keys": [...] }
```

`discovery_base` is optional. A fourth field, the optional `ca_cert_pem` string, is for issuers that serve TLS from a private CA, and both `discovery` and `explicit_url` accept it.